**Turn-based and stream-based AI, as Netomi compares them**

Justin Wexler, President of the enterprise AI company Netomi, draws a line between two kinds of customer-facing AI: "Turn-based AI is task-oriented. Stream-based AI is scene-aware." The comparison below follows the account that he and Netomi Founder and CEO Puneet Mehta give.

| | Turn-based AI (a chatbot) | Netomi's stream-based agentic system |
|---|---|---|
| Trigger | Waits for a question | Follows the experience as it unfolds |
| Aim | Tries to complete a task | Adapts the experience in real time |
| Earlier browsing | Starts as though none of it happened | Treats behavior during the visit as context |

**Reach.** Wexler said Netomi works with the two largest airlines in the world. For one of them, Netomi handles about 6.4 million chat visits a year, while that airline's digital experiences receive more than 2.2 billion visits.

**Input.** A stream-based system cannot rely on typed questions. Mehta named three sources of context that Netomi uses instead: what is happening in the world, what the brand already knows about the customer, and how the customer behaves during the visit. Netomi brings these signals together within each brand's privacy and consent policies. Conversation still has a place, because the AI can ask a quick question right in the experience when something is genuinely ambiguous.

**Mechanism.** Scene awareness comes from the stream-based agentic runtime, the first of three new technologies in the architecture Netomi rethought for Agentic Digital Experience (ADX). According to Mehta, the runtime keeps interpreting what the customer is doing, which elements are on screen and how they relate to one another, so it can adapt content, offers and layout together as circumstances change.